**Why did cached input cost more than $2 / MTok on Claude Sonnet 5.6?**

*Turned on prompt caching to save money. Some input tokens now cost more than before. Bug?*

No bug: storing a prompt in the cache is priced above normal input, and the saving comes from reads. For Claude Sonnet 5.6 the rates per million tokens (MTok) are:

| Operation | Price |
| :-- | :-- |
| Base input | $2 |
| 5-minute cache write | $2.50 |
| 1-hour cache write | $4 |
| Cache read | $0.10 |

The higher charges that you noticed are cache writes. A 5-minute write adds $0.50 per MTok over base input, and a 1-hour write doubles the base rate. The $0.10 read price is specific to Sonnet 5.6, since cache read prices differ by model.